Preparing a live walkthrough, a developer advocate wants the agent's commits to show up more often and wants to cap how long a session lasts. She is adapting Anthropic's Long-Horizon Coding Agent Demo, the archived re:Invent 2025 repository anthropics/riv2025-long-horizon-coding-agent-demo.

Both settings are among the six optional environment variables in its ONBOARDING.md:

- `PUSH_INTERVAL_SECONDS`: how often commits are pushed (default 300)
- `SESSION_DURATION_HOURS`: maximum session length
- `SCREENSHOT_INTERVAL_SECONDS`: screenshot capture interval
- `DEFAULT_MODEL`: model ID override
- `CLAUDE_CODE_ENABLE_TELEMETRY`: set to `1` for OTEL (OpenTelemetry) telemetry
- `AGENT_OBSERVABILITY_ENABLED`: set to `true` for AgentCore observability

None of these is secret. She lowers `PUSH_INTERVAL_SECONDS` below 300 for more frequent pushes and sets `SESSION_DURATION_HOURS` for the cap. The two switches take different values: telemetry expects `1`, while observability expects `true`.